**One command for the on-call notes**

An aquarium-maintenance service wants a line that any teammate can paste into a shell to pull proof that a given Access Transparency event was recorded, changing only one number.

The inclusion endpoint of the transparency log (beta, Compliance API) is a `GET` that takes the event's log position as the query parameter `leaf_index`. In curl, `-G` combined with `--data-urlencode` places that value in the query string:

```bash
curl --fail-with-body -sS -G \
  "https://api.anthropic.com/v1/compliance/transparency_log/inclusion" \
  --data-urlencode "leaf_index=41" \
  -H "x-api-key: $ANTHROPIC_COMPLIANCE_ACCESS_KEY" \
  -H "anthropic-version: 2026-10-21"
```

Replace `41` with the `transparency_log_leaf_index` found on the Activity Feed event. The key in `x-api-key` is the same key, with the same scope, that the team uses for the Activity Feed.